Otto Travel, a business travel plugin in the Claude marketplace, lists 17 tools in total. Twelve of them concern flights, hotels, rental cars, preferences and loyalty programs. The other five are:

- `get_bookings`
- `get_booking_detail`
- `cancel_booking`
- `task_status`
- `read_skill`

Three of those five names refer to bookings in general, without naming a flight, hotel or car.